`SandboxManager.getLinuxGlobPatternWarnings()` in Anthropic Sandbox Runtime (srt) returns the glob entries skipped on Linux, as configured, for the embedder to show: first the skipped write patterns, then read patterns lacking a literal starting directory. A `denyRead` or `allowRead` glob with a wildcard in its first path component, such as `/**/*.pem` or `/opt*/keys/**`, is skipped; a relative pattern starts at the current directory. A skipped pattern hides nothing. As a `denyRead`, or as the path of a `mode: "deny"` credential file, it leaves every matching file readable. The only other sign is a line under `SRT_DEBUG`.